An event from April 2026 falls after January 2026, where the training data of Claude Fable 5 ends and through which its knowledge is most extensive and reliable. The same event falls before the corresponding date for Claude Fable 5.2 and Claude Haiku 5.5 (June 2026) and for Claude Opus 5.6 and Claude Sonnet 5.6 (October 2026). Anthropic calls the date being compared here the reliable knowledge cutoff.